Designers at a furniture maker wait days for someone to notice that they asked for more Claude Enterprise budget. A scheduled job on the Spend Limits API (Claude Enterprise organizations only) can clear those increase requests in three steps. It begins by listing the pending ones, here in the Python SDK:

```python
client = anthropic.Anthropic()

increase_requests = client.beta.organization.spend_limits.increase_requests.list(
    status=["pending"], limit=100
)
```

Second, it applies the company's own approval policy. One option is to auto-approve when the member's current `amount` is below a threshold and route larger caps for manual review. Third, it resolves each request by approving it with a new cap or denying it. Listing needs the `read:spend_limits` scope on the Enterprise Admin API key, and approving or denying needs `write:spend_limits`.